Balances are concealed and chats are left visible: that is the split a Claude user gets after switching on one particular setting in Personal Finance, Claude's beta feature for individual accounts. Someone who enables it should not expect their conversations to be covered, since only the balance figures are hidden. The setting is called privacy mode, announced in the Claude changelog on December 18, 2026.